Course certificates on an online pottery school need the student's name printed on them. Students log in with Claude accounts, and the developer is choosing what to request and wondering what they will see when asked to approve.

Scopes control this in Sign in with Claude, a beta feature of Claude Platform. A scope is an item in the authorization request's `scope` parameter naming what the app asks for. `openid email` gets the user's identity and email address, and the approval page lists these as **Confirm your identity** and **Share your email address**. Adding `profile` gets the user's name as well, so the school's Python query parameters include:

```python
"scope": "openid email profile",
```

For these scopes, the approval page doesn't ask the student for an organization. An app that has no use for names can keep `openid email`.